An airline's rebooking assistant runs under a Priority Tier commitment, and a developer's internal chargeback sheet makes it look almost free: heavy traffic, and only a small charge.

The sheet is built on the Usage and Cost Analytics API (beta), and the data is behaving as designed. Requests served under the commitment appear on `GET /v1/organizations/analytics/usage` with `service_tier: "priority"`. On `GET /v1/organizations/analytics/cost` they add zero token cost to `amount` and to `list_amount`, because the commitment covers them. The commitment fee is billed separately and isn't in this data, so the sheet has to take it from elsewhere. Web search on those requests is the exception and is billed at the standard rate. This Python call shows it by tier and kind of charge:

```python
import anthropic

client = anthropic.Anthropic()

rows = client.beta.organization.analytics.cost.list(
    starting_at="2026-09-01T00:00:00Z",
    ending_at="2026-10-01T00:00:00Z",
    group_by=["service_tier", "cost_type"],
)
```